Tomás maintains a plugin for his architecture firm. The project-tracking service that it connects to makes everyone log in, so he assumed that he had to flag this in the configuration and wrote the following in the server's entry:

```json
"oauth": true
```

That line works against him. Claude Code skips any server whose entry contains `"oauth": true`, so the project tracker is left out.

To add a remote MCP (Model Context Protocol) server to a plugin for Claude Desktop on 3P, Tomás puts an entry for it in the plugin's `.mcp.json` file, written in Claude Code's format. The entry needs no `oauth` field at all, even though this server requires users to sign in. His fix is to delete the line and leave the field out.